**New to this provider. Anthropic's safety systems keep some data for each workspace, and I'd like to see where it ends up. Which attribute tells me?**

Look at `inference_data_privacy.safeguards_storage` in the `anthropic_beta_workspace` data source of the Anthropic Terraform provider. It says where the data that Anthropic's safeguards systems retain for the workspace goes, and it does so through three nested options: `external`, `internal` and `none`. One caution applies when reading it: a recent change may not have taken effect yet. Terraform reads the parent attribute only if `efs-2026-10-01` is in `betas`, and `safeguards_storage` is included even when your organization doesn't have External Storage enabled.

```hcl
variable "workspace_id" {
  type = string
}

data "anthropic_beta_workspace" "this" {
  workspace_id = var.workspace_id
  betas        = ["efs-2026-10-01"]
}

output "safeguards" {
  value = data.anthropic_beta_workspace.this.inference_data_privacy.safeguards_storage
}
```